The rubric used by the hiring-screener skill in Anthropic's Small Business plugin sorts job requirements into three tiers, and the tier a criterion sits in matters more than how it is worded. Must-have items disqualify a candidate when absent. Should-have items are the real differentiators; they are weighted and scored, and the ranking comes from them. Nice-to-have items carry a small positive weight and never disqualify anyone.